Developers at a robotics startup ask to work on remote build machines from Claude Desktop. Before agreeing, Yusuf, who administers the deployment, wants to know where each person's login to the model provider ends up.

In a Claude Desktop 3P deployment managed with the Enterprise Admin Console, Anthropic's hosted console for the app's settings, users authenticate to the inference provider separately from their Claude sign-in. Claude Desktop stores the tokens from those provider sign-ins only on the user's device.

One condition changes where a token can travel. If the administrator allows SSH hosts, Claude Desktop can pass the token in use to them. Yusuf therefore reviews the remote machines as possible recipients of a developer's provider token before he allows them as SSH hosts.